A retired teacher, Walter, ended up with an old Claude account registered to an email address he no longer wants to use. He has already cancelled its subscription and had his phone number unlinked. Now he would like the account gone rather than simply left idle.

Claude lets him remove it from the settings. Walter navigates to Settings > Account, clicks "Delete Account" and follows the prompts. He should be sure first: deleting a Claude account is permanent, and he will no longer have access to its saved chats. If any of that data matters to him, exporting it before deletion is recommended. Should the page show "Contact support" where the delete button would be, Walter needs to ask the Support team for help with the deletion.